**Is Claude Managed Agents just another name for the Claude we talk to in Slack?**

No. The Slack product is Claude Tag, and Claude Managed Agents is a different product aimed at developers. It is a pre-built agent harness that runs in managed infrastructure.

Setup differs too. Claude Tag's settings live on claude.ai pages, whereas you configure Claude Managed Agents on the Claude Platform through the Managed Agents API. To get access to Managed Agents, you need a Claude API key.